Missing-path messages in the Claude API memory tool are the strings your application returns when Claude names a file or directory that is absent. The recommended wording differs by command:

```text
view:         The path {path} does not exist. Please provide a valid path.
str_replace:  Error: The path {path} does not exist. Please provide a valid path.
insert:       Error: The path {path} does not exist
delete:       Error: The path {path} does not exist
rename:       Error: The path {old_path} does not exist
```

Only `view` lacks the "Error:" prefix, and only `rename` reports `old_path`. These are recommendations, and an application can return other text when it needs to.